**Q: Is there a final check before an asset-comps analysis is submitted?**

There is a six-item checklist in the asset-comps writing style guide in Anthropic's anthropics/life-sciences repository, under "Quality Checks Before Finalizing". Before submitting, the writer verifies that:

- Every quantitative claim is cited to its specific source rather than a homepage, either inline or by reference number.
- Every therapy in development has its stage and trial ID cited.
- All approval dates and timelines are cited.
- Clinical endpoints and efficacy data link to trials or publications.
- URLs are specific and functional.
- Conflicting sources are acknowledged and resolved.